**LlamaIndex `Settings` with Claude**

`Settings`, imported from `llama_index.core`, is where the Claude Cookbook's SubQuestionQueryEngine recipe (March 1, 2024) configures LlamaIndex in Python. Three attributes are assigned: `llm` receives the Claude Opus 5.5 object, `embed_model` receives the Hugging Face embedding model, and `chunk_size` is set to 512. Later calls that build indexes and query engines pass no LLM or embedding model of their own.

```python
from llama_index.core import Settings
from llama_index.embeddings.huggingface import HuggingFaceEmbedding
from llama_index.llms.anthropic import Anthropic

llm = Anthropic(model="claude-opus-5-5")
embed_model = HuggingFaceEmbedding(model_name="BAAI/bge-base-en-v1.5")
Settings.llm = llm
Settings.embed_model = embed_model
Settings.chunk_size = 512
```